Ingrid has gone through her checklist twice. The Claude apps gateway policy has a `desktop` key, Claude Desktop is 2.9939.2 or later, the workstation's Claude Code managed settings name the gateway, and it connects over HTTPS on a private network. Those are the four conditions for a policy's `code` settings to apply in Claude Desktop's Code tab, yet sessions start without them.

The place to look is the proxy that her infrastructure team runs in front of the gateway. When such a proxy answers `/managed/settings` with its own 404, the Code tab starts without the policy's `code` settings, even on a machine that satisfies all four conditions. Ingrid should find out whether the proxy is producing a 404 for that path itself, and have its rules changed so that requests for `/managed/settings` pass through to the gateway.